**I paused an agent by mistake on self-hosted Claude Managed Agents and it still shows `pausing`. Any harm in unpausing right now?**

There can be, so hold off until the agent's `status.type` reaches `paused`, which usually happens within 30 seconds. Unpausing earlier carries two risks: a worker can execute an open tool call although your client sent no message, and the agent can reply to an earlier message. With the Python SDK, rerun this until you see `paused`:

```python
client = Anthropic()

agent = client.beta.agents.retrieve("agent_local_011CYm1BLqPXpQRk5khsSXrs")
print(agent.to_dict().get("status"))
```

Reaching `paused` doesn't close every call. Custom tool calls, and calls that are waiting for approval, can remain open at that status.